Spelling out a full path like "Go to Settings > Integrations > API Keys" tells a reader exactly where to click, and a line such as "You should see a green confirmation banner" tells them what should appear once a step is done. Alongside these, a how-to article should open every step with a verb, and its steps should be checked, either by testing them or by comparing them with a recent ticket resolution. This advice for how-to articles comes from `/kb-article`, the knowledge base skill in the customer-support plugin of Anthropic's knowledge-work-plugins repository.